A data engineer at a travel agency feeds staff conversations with Claude into an internal analytics pipeline. Her scheduled job polls the Compliance API on a timer, and she would prefer that transcripts come to her as they happen.

If the agency is a Claude Enterprise organization, Inference hooks offer a push-based alternative to that polling; other organizations don't have the feature. Inference hooks make Anthropic send a signed HTTPS `POST` with the conversation transcript to a server she runs, once for each governed request, and wait for an allow or deny verdict. A server that never denies becomes a real-time archive.

She hosts the service at a public `https://` URL on port 443 and has an administrator set it as the endpoint. For every request, it answers `{"action": "allow"}` without conditions and then persists the request body for the pipeline.